**Platforms with multilingual support in both the Messages API and Managed Agents**

*We've run Claude in production for a while. Our next product serves several languages and mixes direct Messages API calls with Managed Agents. Which platforms cover both?*

Three platforms list multilingual support for both APIs:

- Claude API
- Claude Platform on AWS
- Claude Models on Google Cloud (Anthropic managed)

On each of these, working in languages other than English is available for all models through the Messages API and through Managed Agents alike, and it is always on. Read the Google Cloud name carefully: the Anthropic managed offering is the one in this group. Claude Models on Google Cloud (Google managed) is a separate platform, where the Messages API is the only API listed for multilingual support.